When someone asks Claude about Monta, electric vehicle charge points, chargers, charging sessions, sites, teams, wallets or price groups, the Monta plugin has a general skill intended for the question. That skill carries the core knowledge needed to work with the Monta API by way of the Monta MCP tools. Its name is `monta-api`.